`trigger` is the event-specific input field that a Claude Code `Setup` hook receives alongside the common input fields. Its value is either `"init"` or `"maintenance"`. Claude Code passes the field inside the JSON context for the event, which a command hook reads from stdin. An example payload looks like this:

```json
{
  "session_id": "abc123",
  "transcript_path": "/Users/.../.claude/projects/.../00893aaf-19fa-41d2-8238-13269b9b3ca0.jsonl",
  "cwd": "/Users/...",
  "hook_event_name": "Setup",
  "trigger": "init"
}
```